**Questions and answers about Nomura Research Institute (NRI)**

*What kind of company is NRI?*
It is a Japanese consulting and IT solutions firm, profiled in an Anthropic customer case study for its use of Claude in Amazon Bedrock to automate complex Japanese document analysis.

*How was it formed?*
Two companies merged. One was Nomura Research Institute, established in 1965 as the first private think tank in Japan. The other was Nomura Computer Systems, which introduced Japan's first commercial computers.

*What are its business segments?*
There are four: Consulting, Financial IT Solutions, Industrial IT Solutions and IT Platform Services.

*In which sectors does NRI apply generative AI?*
The case study lists securities, banking, distribution and manufacturing. It says that this wide implementation helps address Japan's labor shortage while modernizing operations for major clients.

*How do teams serving different industries share what they learn?*
NRI has an AI Center of Excellence, abbreviated AI-CoE, which coordinates knowledge sharing between industry teams. The coordination is meant to keep solution deployment efficient while security standards are maintained.

*Does NRI follow a set order when adopting AI?*
Yes, it has developed a three-phase approach. AI is first applied to individual business operations. In the second phase it is integrated with enterprise-wide systems. The third phase is the development of AI-native applications. According to the case study, this progression has let NRI deliver measurable improvements to a client base that includes top Japanese companies with global operations.